An auction house's lot-description agent now receives a call from Anthropic when a run begins, and the receiver logs it and does nothing else. The TypeScript developer isn't sure what step comes after the log line.

In a webhook-triggered self-hosted deployment of Claude Managed Agents (beta on the Claude API and Claude Platform on AWS), `session.status_run_started` is the cue to start the worker, the code that runs sessions on the auction house's servers. Two steps follow. The handler drains the environment's work queue, claiming the items that are waiting there. It also gives each claimed work item to the SDK's item method.

For this developer the method is `handleItem()`. The Python SDK names it `handle_item()`, and the Go SDK names it `HandleItem()`. Those three SDKs support the webhook pattern; the `ant` CLI does not.